**Q: Our `claude -p` job hit "cannot resume into worktree." A teammate says retrying is pointless because it fails forever. True?**

Only before Claude Code v2.1.260, which didn't write the cleared binding, so every retry of the same resume failed identically.

In `-p` runs and the Agent SDK, `Error: cannot resume into worktree <path>: ...This session was not started.` is the counterpart of the interactive `Did not re-enter` message: the session's binding to its git worktree was refused as unsafe. Claude Code clears that binding before exiting, and the error says so. The next resume continues in the current directory without worktree isolation. One exception remains: if you suppress transcript writes, the clear can't be saved and the same command is refused again.